A sailing app turns tide tables into plain-language harbor advice with Claude. Its networking module borrowed type names from the `anthropic` Python SDK to describe connections and proxies, and after the move to 1.x those names can no longer be found.

Version 1.x removed four re-exports. `Transport` and `ProxiesTypes` are gone from the top-level `anthropic` package, and `AsyncTransport` and `ProxiesDict` are gone from `anthropic._types`. The SDK's HTTP layer is now `httpx2`, the maintained, API-compatible fork of `httpx`, and the replacements live there. Transports are typed with `httpx2.BaseTransport` or `httpx2.AsyncBaseTransport`. A proxy is an `httpx2.Proxy` or simply a proxy URL string.

```python
import httpx2

def network_settings(transport: httpx2.BaseTransport, proxy: httpx2.Proxy | str): ...
```

Because the module now imports `httpx2` directly, the project should also declare it as a dependency, for example `httpx2>=2.0`.